After a weekend of work, a hobbyist programmer named Alice has a new retrieval example and an unrelated typo fix for Anthropic's Claude notebook collection. She needs to know what to call her branch, how to divide the changes and how to submit them.

The Git workflow in the CONTRIBUTING.md of the Claude Cookbooks (anthropics/claude-cookbooks) starts with a feature branch named `<your-name>/<feature-description>`:

```bash
git checkout -b alice/add-rag-example
```

Commits should be atomic, which the guide spells out as one logical change per commit, with clear, descriptive messages and references to issues when applicable. Alice's example and her typo fix therefore belong in separate commits, and since the guide also asks for one feature or fix per PR (pull request), in separate PRs. To finish each one, she pushes and opens the PR:

```bash
git push -u origin your-branch-name
gh pr create
```

The GitHub web interface is an accepted alternative to `gh pr create`.